**Choosing between a remote install and managed settings for a missing hook**

Before fixing a plugin hook that stays inactive in a Claude Desktop SSH session, answer three questions. Did your organization provide the plugin? Does your organization depend on the hook to block actions? A yes to either means an administrator should define the hook on the remote machine. Does your organization limit hooks? Then the administrator should add the hook to managed settings. With no to all three, install the plugin on the remote machine yourself.